**python-sdk#2951 and go-sdk#1024**

python-sdk#2951 and go-sdk#1024 are the two experimental SDK implementations that SEP-2127 (created 2026-01-21, Final, kept as a historical record) lists for MCP Server Cards, the pre-connection metadata documents of remote Model Context Protocol (MCP) servers. The Python SDK pull request covers server-side card construction and serving, client-side fetch and validation, and Pydantic models for the `ServerCard` shape. The Go SDK pull request is a server-side reference implementation for constructing and serving cards.